**Q: I've done plenty of S3 work, and I assume the scribe skill in the Zoom plugin always needs an AWS access key pair for batch jobs. Correct?**

Not always. The requirement is conditional in the environment-variable reference for the scribe skill, which belongs to the partner-built Zoom plugin in Anthropic's knowledge-work-plugins repository. `AWS_ACCESS_KEY_ID` and `AWS_SECRET_ACCESS_KEY` are both AWS credentials, and they are required for batch jobs if you are not using pre-signed access.

A third variable, `AWS_SESSION_TOKEN`, is a temporary credential token, and it is marked as "Often" required for batch. For obtaining the AWS credentials, the reference names two origins: IAM (AWS Identity and Access Management) or temporary credentials issued by STS (AWS Security Token Service).